**Missing `.describe()` text or a fallback warning in a v2 MCP server**

A fallback warning in the log, or `.describe()` text absent from advertised schemas, can come from an outdated Zod in a server on MCP (Model Context Protocol) TypeScript SDK v2. Anthropic's mcp-builder guide for SDK v2 explains that Zod 4.0–4.1 schemas fail type-checking in `registerTool`, yet the server can still start under `tsx`, which does no type-checking. The SDK then logs the warning and, before Zod 4.1.13, loses descriptions such as this one:

```typescript
inputSchema: z.object({ name: z.string().describe("Who to greet") })
```

Zod 3 is unsupported in v2 altogether. The required version is `zod` `^4.2.0` or later.